"Compare this week's fish prices with supplier quotes and post a summary to the kitchen board." A restaurant group's developer is about to launch that request and figures any problems will show up in testing.

They would show up late. A Claude Managed Agents session (one run of an agent) that lacks a tool, credential, data mount or context discovers the gap mid-run, then flails and gives up, however clear the ask. Reconciling resources before creating the session prevents this. Walk through the task and confirm that:

- every action maps to a configured tool or MCP server, including posting to the board;
- every MCP server has a credential in a vault, the resource that stores secrets;
- every referenced file, like the price sheet, is mounted;
- every referenced host, like the supplier's site, is reachable.

Call `sessions.create()` once all four hold.